**Getting Docker working before an nf-core pipeline run**

When the Docker daemon is stopped, this command starts it:

```bash
sudo systemctl start docker
```

When Docker reports permission denied, the remedy is the command below, after which the user must log in again:

```bash
sudo usermod -aG docker $USER
```

When Docker is absent altogether, the installation page is https://docs.docker.com/get-docker/. All three remedies come from the Docker table in the environment check step of `nextflow-development`, the nf-core skill in Anthropic's Bio-Research plugin.